Shared state is a multi-agent pattern in which agents coordinate through a persistent store that all of them can read and write directly. Anthropic's April 10, 2026 post on multi-agent coordination patterns advises picking it over a message bus when agents build on accumulated findings over time. The post's illustrative case is a research synthesis system that gathers knowledge continuously: its agents return to the store repeatedly, see what others have discovered, and adjust their investigations.